A cloud engineer at a biotech startup likes to script everything and is searching for a command that creates the Google sign-in credentials for Claude in Office.

For the Claude Office add-in's Vertex AI path in `/claude-for-msft-365-install:setup`, no `gcloud` command exists to create the OAuth client. She creates it in the Google Cloud console, substituting her project ID:

```
https://console.cloud.google.com/apis/credentials?project=<PROJECT_ID>
```

There she selects Create Credentials → OAuth client ID and enters:

- Application type: Web application
- Name: `Claude for Office`
- Authorized redirect URI: `https://pivot.claude.ai/auth/callback`

After clicking Create, she copies the Client ID and Client Secret and pastes them back to Claude. Enabling the Vertex API does have a command:

```bash
gcloud services enable aiplatform.googleapis.com --project=<PROJECT_ID>
```